A platform engineer who cares about static types opens the Anthropic SDK for Ruby and notices files ending in `.rbi` as well as files ending in `.rbs`. She is about to edit one of each and asks what will verify them.

The library supports two separate type checkers, and each has its own file type. According to CONTRIBUTING.md in anthropics/anthropic-sdk-ruby, sorbet is used for verifying the `*.rbi` files and steep is used for verifying the `*.rbs` files. Her `*.rbi` edit will be checked by sorbet and her `*.rbs` edit by steep.

One script covers linting and type checking together, running the linters and the type checkers:

```bash
$ ./scripts/lint
```